A data engineer at a publishing house has written Pydantic models for people and their relations but isn't sure where the schema goes in the API call or where the result comes out. The Claude Cookbook guide "Knowledge graph construction with Claude" shows the structured outputs call in the Anthropic Python SDK:

```python
EXTRACTION_MODEL = "claude-haiku-5-5"

def extract(text: str) -> ExtractedGraph:
    response = client.messages.parse(
        model=EXTRACTION_MODEL,
        max_tokens=4096,
        messages=[{"role": "user", "content": EXTRACTION_PROMPT.format(text=text)}],
        output_format=ExtractedGraph,
    )
    return response.parsed_output
```

The schema class, `ExtractedGraph`, holds a list of entities and a list of relations and is passed as `output_format`. `EXTRACTION_PROMPT` is the instruction template with the document inserted as `text`. The typed result is read from `response.parsed_output`, so she can use `result.entities` and `result.relations` directly.